The password vault entry is gone, and Bao needs the secret for an export job's key at a theater ticket reseller. He has noticed that a Claude settings response lists the company's keys and hopes to copy it from there.

He can't. The `api_keys` array in the Compliance API's effective organization settings response (`GET /v1/compliance/organizations/{org_uuid}/settings`) describes each Compliance Access Key but never returns its secret value. An entry looks like this:

```json
{
  "type": "compliance_api_key",
  "id": "apikey_01Hx7k2mP9nQ4rS6tU8vW0xY",
  "name": "Compliance Export Key",
  "scopes": ["read:compliance_activities", "read:compliance_org_data"],
  "is_active": true,
  "created_at": "2026-03-14T09:30:00Z",
  "created_by_id": "user_01Jz3a4bC5dE6fG7hI8jK9lM",
  "expires_at": null
}
```

The `id` identifies the key and isn't the credential. What Bao does get is useful for making a replacement: `scopes` shows the permissions to request, and `created_by_id` gives the ID of the user who created the key. That field can be `null`, so it won't always point to a person.